**`async_tools` enabled: scripts run on Anthropic's servers**

`async_tools={"type": "enabled"}`, passed when a Claude Managed Agents session is created, turns on async tools. In such a session the agent writes scripts that call its tools, and those scripts execute on Anthropic's servers. The session's events never show a script. Each call that runs still produces its usual events, such as `agent.custom_tool_use` for a custom tool.

```python
session = client.beta.sessions.create(
    agent=AGENT_ID,
    environment_id=ENVIRONMENT_ID,
    async_tools={"type": "enabled"},
)
```

The example uses the Python SDK.